Step 7.5 of the `tres-erp-rule-suggestions` skill (TRES Finance plugin for Claude Code) is an optional but recommended validation. After the ERP rules are applied, Claude offers to export a fresh presync report, an XLSX export that shows how the rules map transactions to accounts. If the user agrees, four things are checked: `no_account_matched` equals 0, meaning full coverage; clearing accounts have a near-zero net; no unexpected accounts appear; and default rule volume is reasonable, holding only edge-case transactions.